**Sometimes a user wants one quick lookup, sometimes a loop over fifty records. Can the same Claude API tool be available for both styles?**

Yes. The `allowed_callers` field in a tool definition names the contexts that can call the tool, and it accepts both at once:

```json
"allowed_callers": ["direct", "code_execution_20260120"]
```

With that value, a model that supports programmatic tool calling, such as `claude-opus-5-6`, may call the tool directly or from code it runs in the code execution container. The recommendation, though, is to choose one caller per tool, either `["direct"]` or `["code_execution_20260120"]`, because a single caller gives Claude clearer guidance on how best to use the tool. Calls from code also require the code execution tool, version `code_execution_20260120` or later, in the request.